**If two Claude cache settings average 3 or 4 percent apart over three runs, can I call a winner?**

Not with confidence. Anthropic's own cache-cost measurements on Claude Sonnet 5.5 contain a useful check on noise. Keep-alive requests refresh the 5-minute prompt cache during pauses, so in a session with no pauses none get sent, and a keep-alive session is the same thing as a plain 5-minute session. Even so, those two setups differed by as much as 23% within a single run of the 20-issue triage job. Each cell in that benchmark holds three sessions (two for the 6-minute keep-alive figures), so a gap of a few percent in a three-run average doesn't count as a clear effect.